A procurement officer notices that Claude Desktop now looks things up on the web without checking with her first. She liked seeing each search before it ran. Her organization has a third-party (3P) deployment with its own search provider, so she asks the administrator what happened.

Claude Desktop v19.9903.0 (2026-12-10) changed this for 3P deployments: web search through an organization's own search provider began running without asking in Cowork and Chat.

The question can be kept through `builtinToolPolicy`, the setting that holds policies for built-in tools. The administrator sets `WebSearch` to `ask` in `builtinToolPolicy`, and Claude keeps asking before such a search. An organization that prefers searches in Cowork and Chat to run without a question needs no change.